A solutions consultant is preparing a demo for a manufacturer whose engineers all model in SolidWorks, and he wonders whether automated design variants can be on the agenda. They can't. The design-space-explore skill in Anthropic's Claude for Manufacturing plugin works only with Autodesk Fusion on the desktop, with no cloud path and no fallback CAD backend. According to the skill, no connector currently reaches SolidWorks, Creo, NX or Inventor, so a customer on any of those tools has no path to it at all, and the skill says to state that plainly rather than let a prospect discover it in a demo. The skill still keeps its CAD-adapter layer, the interface between it and the CAD tool, so that a CAD connector appearing later drops in without a redesign.